Requiring Claude Opus 5.6 to call a tool isn't possible through request settings. A developer instead tells the model in the prompt which situations call for the tool, and adds strict tool use or structured outputs. The request then sets `tool_choice` to type `auto`, which leaves the model free not to call the tool. Sending type `tool` or type `any` produces a 400 error, whether the request goes to the Messages API or only counts tokens. Java and PHP name this parameter `toolChoice`, while C# and Go name it `ToolChoice`.